**I drop one tool from my request when the user finishes a step, and the whole conversation gets reprocessed. Why would such a small edit cost the entire cache?**

Position is the reason. In the Claude Messages API, `tools` comes first in the cached prefix, the opening stretch of the prompt that prompt caching reuses. Any edit to that array therefore invalidates the prompt cache for the entire conversation.

Mid-conversation tool changes solve this. You leave `tools` untouched and change which tools Claude can use between turns with `tool_addition` and `tool_removal` blocks in a `role: "system"` message, keeping the prefix intact. The feature is in beta on the models that support mid-conversation system messages, such as `claude-opus-5-6`, and needs the `inline-tools-2026-09-15` or `mid-conversation-tool-changes-2026-07-01` beta header.